**A client ID and client secret are all I need to copy out for a Zoom Team Chat bot, aren't they?**

Not for a bot. The Team Chat get-started guide in the Zoom plugin (Anthropic's knowledge-work-plugins repository) lists four credentials to gather from the app config, and two of them are marked as bot-related:

- `ZOOM_CLIENT_ID`
- `ZOOM_CLIENT_SECRET`
- `ZOOM_BOT_JID`, for the bot type
- `ZOOM_ACCOUNT_ID`, for bot-type use cases

Bot type means an integration on the Chatbot API, whose messages appear as the bot. The client ID and secret carry no type label in the guide's list, while the other two are tied to the bot type rather than to the user type (Team Chat API).